**Does cloning over SSH keep an HTTPS token away from the code host's API?**

A repository's SSH remote doesn't stop Claude Code from sending your HTTPS token or password to GitLab, Bitbucket, or Azure DevOps, except in a limited watch (a watch being the period when Claude keeps checking a pull request and pushing fixes). On those three hosts, reads and writes go through the web API, and Claude Code may give that API either your `glab` token or the credential git holds for the repository's HTTPS address. This is how the `/ship` and `/steward` commands behave.